**Q: Two things for Claude Models on Google Cloud (Google managed): who holds the user profiles, and can I drop the ID into the JSON payload?**

The profiles live in an Anthropic organization on another platform. Normally that's an organization on the Claude API, and you can use an organization on Claude Platform on AWS instead. With that alternative, be aware that profiles there don't always report restrictions or bans.

As for the payload: no. On this platform the ID belongs in the `anthropic-user-profile-id` header, not in the request body:

```
anthropic-user-profile-id: uprof_011CZkZCu8hGbp5mYRQgUmz9
```

The ID attributes the request to an end customer. Your requests to Claude still use your cloud platform's credentials, and each Google Cloud project that sends IDs has to be linked first to the organization that creates the profiles.